**Same struct for a Safety Notice from the API and a Safety Notice file?**

Almost, with three fields to treat as optional. The Safety Cases API (beta, part of the Compliance API) returns a Safety Notice, Anthropic's message about your Safety Cases or organization, with eight fields:

- `type`, which is `compliance_review_notice`
- `id`, such as `rvn_01Jt5Yw2MnQx8VbK4zRcHd6F`
- `organization_id`
- `case_ids`, such as `["rvc_01Hq3Zt8KpWv5NcR2yLbXs7D"]`
- `kind`, an object such as `{"type": "response_requested"}`
- `created_at`
- `message`
- `respond_by`, which is `null` when there's no deadline

A Safety Notice file drops `type` and `organization_id` and adds `schema_version`. The other six fields appear in both forms, so a shared struct can use `id`, `case_ids`, `kind`, `created_at`, `message` and `respond_by` as its common core.